**Making a skill available in every session without fetching it**

A developer who wants certain skills present each time a cloud-hosted or sandboxed agent starts, with nothing to retrieve from outside, can ship them inside the agent's deployment artifact as static assets. This differs from user-level and organization-level skills, which have to be provisioned into the sandbox from somewhere external. Skills delivered with the agent in this manner are what Agent Skills implementations call built-in skills.